**`programs.efs.features`**

`programs.efs.features` maps the features of Enterprise Frontier Safeguards on a Claude API user profile (beta `BetaUserProfile`):

- `data_retention_exemption` is use of models that normally require data retention, without the data being retained.
- `cmek` is customer-managed encryption keys.
- `storage` is customer-owned storage.

Every feature that the caller's organization may read has a key, whether or not it is approved. A missing key does not mean that the feature is inactive. Anthropic may add features, so unrecognized keys should be ignored. The `programs` object is present when no user-profiles beta header is sent.